On a shared lab machine, Mei-Ling typed `/effort ultracode off` into Claude Code and got back `Invalid argument`. She also saw that turning ultracode on had pushed her session up to `xhigh` effort, which never happens on her own laptop.

The lab machine was running an older release. Before Claude Code v2.1.284, `/effort ultracode` set the session's effort level to `xhigh`, and `/effort ultracode off` failed with exactly that error. From v2.1.284 on, ultracode, the setting that has Claude plan dynamic workflows for substantive tasks automatically, runs at whichever effort level the session uses, and `/effort ultracode off` turns it off. Launching with `claude --effort ultracode` is a separate route that does set the effort level to `xhigh`.